**`compose-sandbox` and `default`: environments that come with workers**

`compose-sandbox` is the environment that the quickstart stack of a self-hosted Claude Managed Agents server creates, and `default` is the one from the Helm charts. Each deployment also runs the environment's workers, so you set up nothing more if those are enough. Workers of your own run as they do for self-hosted sandboxes, through `ant beta:worker` commands or SDK workers. Webhook-triggered workers are the exception, as the server sends no webhooks.